**How to handle the "Link your Claude organization" click in Python**

Place this button where customers manage billing or integrations, copying Anthropic's ready-made HTML, colors and logo. The function below starts a Linked billing approval (Claude Platform OAuth, beta) on each click. No Anthropic SDK covers `auth.claude.com`, so it calls HTTP directly with `httpx2`, which comes with the Anthropic Python SDK.

```python
import base64, hashlib, os, secrets
from pathlib import Path
from urllib.parse import urlencode

import httpx2

CLIENT_ID = "clid_01ABcDeFgHiJkLmNoPqRsTuV"

def start_approval(user_profile_id: str) -> tuple[str, str, str]:
    state = secrets.token_urlsafe(32)
    verifier = secrets.token_urlsafe(64)
    digest = hashlib.sha256(verifier.encode()).digest()
    response = httpx2.post(
        "https://auth.claude.com/v1/oauth/par",
        json={
            "response_type": "code",
            "client_id": CLIENT_ID,
            "redirect_uri": "https://app.example.com/claude/billing/callback",
            "scope": "billing:attribution",
            "connection_type": "organization_shared",
            "connection_auth_target": "platform",
            "user_profile_id": user_profile_id,
            "state": state,
            "code_challenge": base64.urlsafe_b64encode(digest).rstrip(b"=").decode(),
            "code_challenge_method": "S256",
            "client_assertion_type": "urn:ietf:params:oauth:client-assertion-type:jwt-bearer",
            "client_assertion": Path(os.environ["CLIENT_ASSERTION_FILE"]).read_text().strip(),
        },
        timeout=10,
    )
    if not response.is_success:
        raise RuntimeError(f"Request failed: {response.status_code} {response.text}")
    query = {"client_id": CLIENT_ID, "request_uri": response.json()["request_uri"]}
    url = f"https://auth.claude.com/oauth/authorize?{urlencode(query)}"
    return url, state, verifier
```

To use it:

1. Replace the client ID and redirect URI with your app's own registered values.
2. Pass the stored ID of the customer's user profile, the record in your organization that stands for that customer.
3. Save `state` and the verifier on your back end, tied to the browser session and the customer's record. The verifier is the PKCE code verifier, a random secret proving that your back end started this approval. The request carries a challenge computed from it.
4. Redirect the browser to the returned URL.

The client assertion, a JWT from your identity provider, is read from its file on every call because it rotates. Run the whole function for every click, since a `request_uri` is single-use and expires after 10 minutes.